One million input tokens plus one million output tokens come to $30 at the base rates of Claude Opus 4.8: $5 for the input and $25 for the output. Each output token therefore costs five times as much as an input token. The way to halve that total to $15 is to send the work through the Batch API, whose 50% discount applies to input and output alike.